Keeping track of sub-agents in a Claude Code session inside VS Code got two aids in release 2.1.269. Running subagents now show live progress rows under the tool-call groups in Focus view. For a fuller picture, with per-agent cards, read-only transcripts and a Stop agent control, the user opens the "N agents" pill in the footer, which brings up the agent map.